**`archive` on federation issuers and rules (Anthropic Python SDK, beta)**

`archive` exists on both federation resources in the SDK's `beta` namespace. `client.beta.organization.federation.issuers.archive(federation_issuer_id)` sends POST /v1/organizations/federation_issuers/{federation_issuer_id}/archive and returns a `BetaFederationIssuer`. `client.beta.organization.federation.rules.archive(federation_rule_id)` sends POST /v1/organizations/federation_rules/{federation_rule_id}/archive and returns a `BetaFederationRule`. Neither the `issuers` resource nor the `rules` resource has a `delete` method.

```python
# client is an Anthropic Python SDK client
issuer = client.beta.organization.federation.issuers.archive(federation_issuer_id)
rule = client.beta.organization.federation.rules.archive(federation_rule_id)
```